**Inside a Compute Engine VM, where does the token for Claude API federation come from, and do the query parameters matter?**

It comes from the instance metadata server, which returns a Google-signed identity token on demand:

```text
GET http://metadata.google.internal/computeMetadata/v1/instance/service-accounts/default/identity?audience=https://api.anthropic.com&format=full
Metadata-Flavor: Google
```

Send the `Metadata-Flavor: Google` header, and treat both parameters as significant. Set `audience` to the value you register on the Anthropic side, here `https://api.anthropic.com`. Include `format=full` so the token carries the `email` claim, which a Workload Identity Federation rule for Google Cloud should match alongside `sub`. The request is the same on Cloud Run, Cloud Functions, App Engine, and GKE with Workload Identity.